**Q: Checking my understanding of Claude for Manufacturing's RFQ chain: when a buyer pushes back on price, it leaves the CAD model alone?**

That's right. The rfq-to-quote skill does not re-run step 7, the design step that builds the internal estimating model, when a customer counters on price, and it never reopens CAD for a counter. The reasoning is that nothing about the part changed. Instead, the `quote-build` skill, the member of the chain that works out hours and drafts the quote, re-derives the price from the stored operation record. The revised quote then goes through Gate 4, where the estimator reviews and releases it, like any other revision.